After dynamic workflows have been shut off on a Claude Managed Agents (beta) agent of type `multiagent_20261001`, an update that edits something else and never mentions the setting leaves them off. An update that passes null for the setting turns them back on, so omitting the field and nulling it are different operations. Shutting them off suits users who declined workflows or want low cost. Because this type enables them by default, doing so takes an explicit value:

```
workflows: {"type": "disabled"}
```